# Workshop handout: preparing a computer use demonstration

This checklist is for presenters who will show Claude operating a desktop through the computer use tool, which gives Claude screenshot, mouse and keyboard control.

**1. Get the working example.** Anthropic's reference implementation lives at https://github.com/anthropics/claude-quickstarts/tree/main/computer-use-demo. It is complete, and it has four parts to point out to attendees:

- `Dockerfile`, the containerized environment;
- `computer_use_demo/tools`, the implementations of the computer use tools;
- `computer_use_demo/loop.py`, the agent loop that calls the Claude API and runs the tools;
- a web interface for the container, the loop and the tools.

**2. Explain the container.** Computer use requires a sandbox in which Claude can interact safely with applications and the web. The reference implementation puts everything inside Docker for security and isolation. Mapped ports are what let the presenter watch the environment and interact with it.

**3. Pick the model before the toolset.** To demonstrate `computer_toolset_20260801`, choose a model that supports it, such as `claude-opus-5-6`. Then open the web interface's sidebar and select the toolset under **Tool Versions**. Claude Opus 4.7, Claude Opus 4.6, Claude Sonnet 4.6 and Claude Opus 4.5 will not do for this, since they support computer use only through `computer_20251124`, which requires a beta header.

**4. Describe the desktop.** The audience will see a lightweight Linux UI. Mutter manages the windows and Tint2 provides the panel, which together give Claude a consistent graphical interface.

**5. Choose a task that fits the installed software.** Applications such as Firefox, LibreOffice, text editors and file managers come preinstalled. A prompt like "Save a picture of a cat to my desktop." calls for desktop interaction and suits a short session.